A silent invalidator, in Claude prompt caching, is something that changes the prompt's bytes between requests without raising an error, such as a timestamp or a reordered JSON key. Caching is a prefix match, so one such change breaks everything after it. The symptom on the Claude API is `cache_read_input_tokens` staying at zero across repeated requests whose prefixes are supposed to be identical. To locate the invalidator, take the rendered prompt bytes from two of those requests and diff them.